**Enterprise Admin API key scopes accepted by the Claude Tag API**

An Enterprise Admin API key is the credential that the Claude Tag API (beta, Claude Enterprise organizations only) accepts. A scope is a permission carried by the key, and two of them count here. With `read:claude_tag`, the key can call every `GET` endpoint. With `write:claude_tag`, it can call every `POST` and `DELETE` endpoint. A key may hold either scope or both, and no other scope gives it access to this API.